**Q: I've reviewed plenty of AI drafts where every cite just says "verify." Why does the claude-for-legal gap analysis skill bother with several different tags?**

A single blanket tag gives the reviewer no order of priority. The reg-gap-analysis skill in the privacy-legal plugin puts it this way: tiering surfaces the real verification work, because "a reader who verifies everything verifies nothing."

The skill has every citation in the gap analysis tagged with where it came from. Model-knowledge citations, those drawn from what the model knows rather than retrieved by a tool, found on the web or supplied by the user, are split into three tiers: `[settled]`, `[verify]` and `[verify-pinpoint]`. The skill also says the tags must never be stripped or collapsed.